Someone who needs an organization member's email address, name or role from the Claude API can find fields called `email`, `name` and `role` in the sample success response for a single-member lookup. Alongside them, that sample 200 body carries `id`, `added_at` and `type`. The call that produces this response is Get User, made with `GET /v1/organizations/users/{user_id}` and the member's user ID in the path.